Priya teaches an evening course on network security at a community college, and a student has asked her how old the idea of verifying every request, instead of trusting the internal network, actually is. She wants a date and a name for her slides.

Anthropic's guide on Zero Trust for AI agents gives both. It traces the roots of Zero Trust, the security approach built on trusting nothing and verifying everything, back to 1994. In that year, according to the guide, Stephen Paul Marsh first formalized the concept in his doctoral thesis at the University of Stirling. Priya can therefore tell the class that the guide places the origin in academic work, 26 years before NIST published SP 800-207 Zero Trust Architecture in 2020.